**What exactly do I type in a C# request to turn on adaptive thinking, and does the config need wrapping in something?**

Assign a `ThinkingConfigAdaptive` straight to `Thinking` on `MessageCreateParams`. Adaptive thinking lets Claude choose when and how much to think. With the Anthropic C# SDK and Claude Opus 5.6, it looks like this:

```csharp
var response = await client.Messages.Create(new MessageCreateParams
{
    Model = "claude-opus-5-6",
    MaxTokens = 16000,
    Thinking = new ThinkingConfigAdaptive { Display = Display.Summarized },
    Messages = [new UserMessageParam { Content = "Solve: 27 * 453" }],
});
```

No wrapper object is required, because `ThinkingConfigParam?` converts implicitly from the concrete variant classes, of which `ThinkingConfigAdaptive` is one. The `Display = Display.Summarized` part opts in to receiving thinking text, which Claude Opus 5.6 omits by default. The types are in `Anthropic.Models.Messages`.